**Q: A colleague keeps saying "swarm architecture." Am I right that this means agents working things out among themselves with no boss agent?**

Yes. In Anthropic's "Building Effective AI Agents" guide, swarm and federated architectures are terms sometimes used for decentralized multi-agent systems. These systems follow collaborative patterns: autonomous agents talk to each other directly in peer-to-peer fashion, negotiate their roles dynamically, and solve complex problems through distributed intelligence. According to the guide, the names swarm and federated reflect an emphasis on emergent coordination rather than imposed control. That sets them apart from centralized systems, where a supervisor agent hands out tasks to specialists.